A newly promoted head of marketing is drafting job descriptions for her team and wonders whether marketers will keep handing out individual tasks or move toward setting direction. One view comes from Anish Chadalavada, co-founder of Gradial, a platform whose AI agents execute enterprise marketing operations and which uses Claude.

In Anthropic's case study on Gradial, Chadalavada said, "The broader direction is toward more intelligent execution." He contrasted the present with what he expects next: "Today, a marketer assigns a job and Gradial executes it. Tomorrow, marketers lay out the strategy and vision, and agents proactively execute it, recommend optimizations, and make improvements continuously."

The first part describes how Gradial worked when he spoke: a person assigns a job, and the platform carries it out. The second part is his forecast. In it, people supply strategy and vision, while agents act without waiting for each assignment, suggest optimizations, and keep improving the work.